More than 40% of active users answering "very disappointed" is the threshold that Anthropic's Founder's Playbook treats as a meaningful sign of product-market fit. The answer comes in response to the question "How would you feel if you could no longer use this product?" Founders deciding whether their minimum viable product stage is over can use this survey as one of the guide's two litmus tests, where it goes by the name Sean Ellis test.